**Readline word boundaries in Claude Code: version and limits**

From v2.1.261 on, Claude Code's editing shortcuts follow readline conventions for where a word begins and ends, which covers keys like `Alt+F`, `Alt+D` and `Ctrl+W`. Assigning different keys to them is not possible through the keybindings configuration file, which offers no actions for these shortcuts. Earlier versions switched the conventions on through a setting named `keybindingFlavor`; that setting has since been deprecated, and giving it a value changes nothing.